**Q: Once a federation issuer exists in the Claude API, which calls read it, change it and retire it?**

Three endpoints in the Claude API's beta reference act on a single federation issuer, each addressed by its ID:

```
GET /v1/organizations/federation_issuers/{federation_issuer_id}
POST /v1/organizations/federation_issuers/{federation_issuer_id}
POST /v1/organizations/federation_issuers/{federation_issuer_id}/archive
```

In order, they retrieve the issuer, update it and archive it. Update and archive are both `POST` requests, so the `/archive` suffix is what tells them apart. All three require an OAuth access token with the `org:admin` scope, which comes from `ant auth login --scope org:admin` or a workload identity federation rule. An Admin API key won't be accepted for any of them.